**`/etc/modules-load.d/vhost_vsock.conf` for Cowork on Linux**

`/etc/modules-load.d/vhost_vsock.conf` is the file that gets the `vhost_vsock` kernel module loaded on every boot. Cowork, the feature for longer agentic work in the Claude desktop app on Linux (beta), requires that module. Create the file with this command:

```bash
echo vhost_vsock | sudo tee /etc/modules-load.d/vhost_vsock.conf
```

It complements `sudo modprobe vhost_vsock`, which loads the module for the current boot only. Use the file when Cowork has reported "Cowork requires the `vhost_vsock` kernel module" and you want the module present after each reboot.